**Beta features and beta headers in the Claude API: three cases from 2024**

A Claude API feature in beta may require an extra request header, and that requirement can be dropped when the feature leaves beta. Three features from mid-2024 show different points on this path.

The first case is long output on Claude Sonnet 3.5. From July 15, 2024, a request could obtain up to 8,192 output tokens from that model by carrying a new header:

```
anthropic-beta: max-tokens-3-5-sonnet-2024-07-15
```

This beta ran for five weeks. On August 19, 2024, Anthropic moved 8,192-token outputs on Claude Sonnet 3.5 out of beta, and `max-tokens-3-5-sonnet-2024-07-15` stopped being required. The length of 8,192 tokens was the same in both announcements, and both applied to Claude Sonnet 3.5 specifically.

Tool use is the second case, and it had already completed the path by then. It left beta on May 30, 2024, on three platforms together: the Claude API, Amazon Bedrock and Vertex AI. No beta header was needed for it from that date.

Prompt caching is the third case, and it was just starting. The feature lets developers cache prompts and reuse them. It was released as a beta in the Claude API on August 14, 2024, and the announcement put the gains at a latency reduction of up to 80 percent and a cost reduction of up to 90 percent. It became usable without a beta header on December 17, 2024.

On August 20, 2024, then, tool use and 8,192-token outputs on Claude Sonnet 3.5 were both out of beta, while prompt caching was six days into its beta period.